ask is a component of the GC AI plugin for Claude. It poses a legal question grounded in the user's GC AI knowledge base, and it can optionally direct that question against specific documents. According to the plugin's Claude marketplace listing, ask is meant for legal research, for summarization, or for Q&A over the user's own files, playbooks and skills.